**Quick reference: five Managed Agents settings, their SDK spellings and recommended values**

Security settings in Claude Managed Agents (beta) are spelled differently in some SDK languages. The first column gives the base name.

| Setting | Java, PHP | C#, Go | Set on |
| --- | --- | --- | --- |
| `default_config.enabled` | `defaultConfig.enabled` | `DefaultConfig.Enabled` | The agent toolset |
| `permission_policy` | `permissionPolicy` | `PermissionPolicy` | Each tool |
| `allowed_domains` | `allowedDomains` | `AllowedDomains` | Each web tool |
| `injection_location` | `injectionLocation` | `InjectionLocation` | Each environment variable credential |
| `budget` | `budget` | `Budget` | Each session and deployment |

**`default_config.enabled`.** Make it `false`, then turn on just the tools that the agent needs. This produces the smallest tool set.

**`permission_policy`.** This is how risky actions get approved. Most tools should be on `auto`. Switch a tool to `always_ask` in two cases: its changes outside the sandbox can't be undone, or text relayed from an end user shouldn't be enough to make it run.

**`allowed_domains`.** Both web tools should have an allowlist. The `web_fetch` list holds only the sites the agent needs, and the `web_search` list holds the sites whose results you want.

**`injection_location`.** For an environment variable credential in a vault, allow request headers only. Pair that with the credential's `networking` (`Networking` in C# and Go) set to `limited`, covering only the hosts the key is meant for.

**`budget`.** Size this cap to the expected cost of a run. The amount is counted in cents, so "500" is $5, not $500.